**Glossary for "Computer and Browser Use with Claude"**

These terms come up when working with the computer-use-best-practices quickstart, a macOS-only demo in Anthropic's anthropics/claude-quickstarts repository.

**`BATCH_REMINDER`.** A nudge toward batching that the demo appends after a lone single-action tool call.

**Browser Use Demo.** A separate, browser-only project in the same repository, built on Docker and Playwright. It is one of two minimal containerized starting points offered in place of the macOS quickstart.

**`computer_batch` and `browser_batch`.** Batch tools with which the model strings predictable actions together in one turn. Where a workload lets the model plan several steps ahead with confidence, batching can meaningfully cut latency and cost.

**Computer Use Demo.** The other containerized option in the repository, which combines Docker with an X11 desktop.

**`computer_use/image.py`.** The file responsible for correct screenshot sizing. It ports the API's reference resize, with the result that the pixels sent are exactly the pixels that the model sees and click coordinates remain accurate.

**Headless Chromium.** The browser build that the `browser` tool relies on. It is fetched once, at roughly 150 MB, with `python -m playwright install chromium`.

**uv.** The faster installation route, which consists of `uv sync` and then `uv run playwright install chromium`. With uv installed, putting `uv run` in front of a plain `python` command takes the place of activating the virtual environment.